**GitHub access of a Claude Approvals `repo/` classifier session**

The session in which a `repo/` classifier runs has read-only access to GitHub. A `repo/` classifier is a custom classifier in Claude Approvals, the public beta for Team and Enterprise organizations. Its `def.yml` can still list entries under `tools` that write, such as `comment`, `labels`, or `reviewers`. In that case the run records what it asks for, and Approvals can carry out the request after the run.